Before adding observability to his recipe app, a solo developer wonders how many switches he must flip on the Claude client to get traces at all. With the `anthropic` Python SDK there are none to flip on the client. An `anthropic.Anthropic()` created with no tracing arguments reports these OpenTelemetry settings through `client.open_telemetry`:

```python
{'propagation': True,
 'traces': {'enabled': True,
  'content_mode': 'metadata_only',
  'max_content_bytes': 750000}}
```

Tracing is on, and so is propagation, meaning the SDK attaches a `traceparent` header that lets the Claude API join its spans to the same trace. `ANTHROPIC_OPEN_TELEMETRY*` environment variables merge into these values. He still has to install `opentelemetry-sdk` with an exporter and register a global tracer provider, since the interface package `opentelemetry-api` records nothing by itself. This tracing is in beta.